`while let Some(event) = stream.try_next().await?` is the loop that consumes a message stream in the Claude API Rust SDK. Each pass through the body handles a single event. When no events remain, the pattern `Some(event)` stops matching and the loop exits. The stream is bound as `let mut stream` ahead of the loop.

```rust
let mut stream = client.messages().create_stream(params).accumulate().await?;
while let Some(event) = stream.try_next().await? {
    if let Some(text) = event.text_delta() {
        print!("{text}");
    }
}
```